**I run a small events business and I'm eyeing the Form Design & Copy plugin from Automations.app. I don't have a brand kit put together, though. Am I right that I'd need one before it can draft a registration form?**

No, the brand kit is optional. According to its Claude plugin marketplace listing, Form Design & Copy uses your website URL to draft forms, and a brand kit is an extra input you can add if you have one. Event registration is among the seven form types it drafts. The other six are lead capture, email signup, contact, quote request, demo, and booking forms, so the same website URL could also be the starting point for a contact or booking form.